`BetaRefusalFallbackInterceptor` takes the place of the `fallbacks` request parameter when a provider lacks server-side support for refusal fallbacks. It ships with the Claude Java SDK and works on the client side. The parameter it stands in for is the beta, server-side option recommended for new Claude Fable 5.2 code, since a refused request without fallbacks simply stops. An example of the interceptor is in the Java SDK repository at `anthropic-java-example/src/main/java/com/anthropic/example/FallbacksExample.java`.